Two groups at a streaming music service handle reports of flagged Claude messages. The security team likes dropping files into cloud storage, while the platform team prefers HTTP calls. One afternoon both answer the same report, with opposite conclusions.

Enterprise Frontier Safeguards (beta) calls these reports Safety Cases and accepts an answer by either route. You can write a response file to the bucket that holds your Safety Cases, or send one request through the Safety Cases API, which is in beta and available on select platforms. For any single Safety Case, though, Anthropic counts the first response. If `no_violation` came first, a later `violation` doesn't replace it, since a response closes the Safety Case and can't be changed.

The two groups should agree on the finding, then use only one of the two routes for each Safety Case.